Claude in Chrome, the browser extension that lets Claude read, click and navigate websites for users, is enabled by default on Team plans. An owner who prefers that users not have access can disable it for the organization with the **Enable for your team** toggle in Organization settings > Claude in Chrome.